Two developers at a regional orchestra disagree about a weekly script that lists Claude's settings in their Slack channels. One assumes the script needs broad permissions, since it touches organization-wide configuration. The other points out that it never changes anything.

The second developer is right. The script is an audit through the Claude Tag API (beta, Claude Enterprise organizations only), and `read:claude_tag` is the single scope an audit requires. The credential is the Enterprise Admin API key described in the Claude Tag API prerequisites. Put it in the `ANTHROPIC_API_KEY` environment variable and create the Python client with no arguments:

```python
import anthropic

client = anthropic.Anthropic()

targets = client.beta.organization.claude_tag.bundles.targets.list(
    "capp_011CZkZjLP1cWxj5EtMmdgbq"
)
```

That call lists where one Bundle, a named set of access such as connectors and repositories, is attached. Reading a channel's settings falls under the same scope.